**Funding searches, Zenodo downloads, figures and data analysis in Claude**

Searching Grants.gov for US federal funding opportunities, pulling a public dataset from Zenodo, getting through a long PDF, locating papers and checking them, producing a figure, and running code against your own data are all handled by the same plugin in Claude. That plugin is named **Claude Science**, like the product it is part of, and you find it in the **Claude Science: Research and analysis** set.